**When an included rule file reaches the review as plain text**

If a repository's default branch is unprotected, a line like `@review-security.md` in the root `REVIEW.md` brings no rules into a review by Claude Code's Code Review. It stays as literal text, or it is dropped altogether when the pull request modifies `review-security.md`. Expansion happens only for a `REVIEW.md` read from a protected branch. For the default branch, a classic branch protection rule or a qualifying ruleset counts as protection; for any other branch, only a qualifying ruleset counts.